# Read, modify, write: notes for Rust and Ruby users of the Claude Tag API

Editing a domain entry (an allow or block rule in a Claude Tag Bundle) often starts with fetching it. The steps below apply to the beta Claude Tag API, which only Claude Enterprise organizations can use.

**1. Learn the local names.** Rust and Ruby each rename a field, and other SDKs change the casing.

| API field | Name in SDKs that differ |
| --- | --- |
| `match` | Rust `request_match`; C#, Go `Match` |
| `methods` | Ruby `http_methods`; C#, Go `Methods` |
| `action` | C#, Go `Action` |
| `read_only` | Java, PHP `readOnly`; C#, Go `ReadOnly` |

**2. Check `read_only`.** This flag tells you whether the API may update or delete the entry. Don't infer it from the **Read-only** label in claude.ai, which summarizes the entry's allowed methods, or from Claude Tag read-only mode, which has no connection to the flag.

**3. Look at the condition.** `match.condition` (Rust: `request_match.condition`) holds an extra test in Common Expression Language (CEL). It is `None` in Rust and `nil` in Ruby when there is no condition. If it has a value, stop here: a condition makes the entry read-only, so the API can display it but refuses to change or delete it.

**4. Trim the object.** A response includes `type`, `id`, `bundle_id`, `read_only`, `created_at`, and `updated_at`. None of these belongs in the update. Carry over only `match` and `action`, and leave the condition field out of `match`, because the API can't set it. C# and Go call that field `Match.Condition`.

**5. Send it** with `POST /domains/{domain_id}` under the Bundle's URL.